Which number belongs in the shortlist for an agent that converts customers' old spreadsheets into a new inventory app? Yusuf wrote down token prices for three Claude models and circled the lowest.

Token price is the wrong unit on Claude Platform, because an attempt that fails is billed too. The useful figure is cost per completed task: total spend on a batch of real conversions, failed attempts included, divided by the number that finished correctly. Yusuf should measure it on his own traffic for every candidate.

The shortlist also needs a stronger model run at lower effort, the per-request setting that trades intelligence for cost. A more capable model can finish with less work and offset much of its per-token premium. On Anthropic's SWE-bench Pro subset, Claude Opus 5.5 at `low` cost only about 7% more per solved task than Claude Sonnet 5.5 at its default.